**Q: I figured a system message in the middle of a Managed Agents conversation could carry an image alongside the text. Can it?**

It cannot. In the Claude Managed Agents beta Sessions API, the content block in a mid-conversation system message is `BetaManagedAgentsSystemContentBlock`, and it is text-only.

The block has two fields. `type` is always `"text"`, and `text` is a string holding the text content. That string has a minimum length of 1, which rules out an empty string. A block of this shape looks like this:

```json
{"type": "text", "text": "Keep replies short from here on."}
```